**Q: I figured the provider-status tables in the anthropics/healthcare fraud-detection skill all update monthly. Is that right?**

A: Only some do. These tables all come from the data.cms.gov DCAT catalog, under the fetch kind `cms-catalog`, but their cadences differ. Each feeds a detector, one of the skill's deterministic claim checks:

- `order_and_referring` lists providers eligible to order or refer, feeds D9, and is weekly.
- `revoked_providers` lists revoked Medicare suppliers, feeds D10, and is monthly.
- `opt_out` holds opt-out affidavits, feeds D14, and is quarterly.
- `owners_*` holds facility ownership for HHA, hospice, SNF and hospital facilities, feeds D18, and is monthly.